**Smart Summary and Query: two text-producing AI Companion features in the Zoom Meeting SDK for Windows**

Anthropic's knowledge-work-plugins repository includes a partner-built Zoom plugin for Claude, which helps plan, build and debug Zoom integrations. One of its guides covers AI Companion, the set of AI-powered meeting features in the Zoom Meeting SDK on Windows. The guide's summary table names three features: `SMART_SUMMARY`, `QUERY` and `SMART_RECORDING`. For each one it gives a short description and the asset generated, meaning the artifact the feature produces.

`SMART_SUMMARY` supplies an AI summary of the meeting, and the asset it leaves behind is a summary document. The guide describes these summaries as capturing key points, action items and decisions. `QUERY` lets users put questions to the AI about the meeting, and its generated asset is a transcript.

Both features have a current helper object, reached through `IMeetingAICompanionController`. Summaries use `IMeetingAICompanionSmartSummaryHelper`, and questions use `IMeetingAICompanionQueryHelper`. An older summary helper, `IMeetingSmartSummaryHelper`, is marked deprecated. The summary helper is obtained from the meeting service (`meetingService`, an `IMeetingService`) like this:

```cpp
IMeetingAICompanionController* aiCtrl = meetingService->GetMeetingAICompanionController();
if (!aiCtrl) return;

IMeetingAICompanionSmartSummaryHelper* summaryHelper = 
    aiCtrl->GetMeetingAICompanionSmartSummaryHelper();
if (!summaryHelper) return;
```

The query helper comes from the same controller through `GetMeetingAICompanionQueryHelper()`.

According to the guide, AI Companion features need three things: the feature must be enabled in Zoom account settings, the user needs host privileges to start it, and the meeting must be in progress (`MEETING_STATUS_INMEETING`).